**Seat maps that can only be changed by clicking**

The seating software at a regional theatre runs in a window full of buttons, and Tomás wants Claude to move block bookings around in it overnight. He copied a sample from an old project, and it names `computer_20251124`.

The Computer Use tool on Claude Platform matches his goal, and its setup uses `computer_toolset_20260801`. That setup has four parts for Tomás to cover: configs, member tools, batch actions, and a `toolset_name` on results. The last part concerns what his code sends back, so his result handling needs attention along with his tool definition.

Because his sample starts from `computer_20251124`, the migration steps from that identifier to `computer_toolset_20260801` apply to him. He follows those steps, and he checks the tool's API support before scheduling the first overnight run.